**Why formal MCP groups brought no new elections**

Avoiding fresh elections, appointments and leadership concepts was a design aim when Model Context Protocol (MCP) Working Groups and Interest Groups were formally defined. Existing roles carry the decisions: a thumbs-up from community moderators creates a group, and a veto is available to core maintainers. Nobody's maintainership status changes. The one addition, the facilitator, is filled by self-nomination. The proposal built this way is SEP-1302 (2025-08-05), which has Final status and does not reflect changes that came after finalization.